**Q: My understanding is that once I've hooked up Firefox Control, the assistant can read the text of every site I have open straight away. Is that right?**

No. The Firefox Control MCP (Model Context Protocol) server needs explicit user consent before it accesses any webpage content, and that consent is required for each domain. You give it through browser-side permissions, meaning the approval happens on the Firefox side.

As an example, suppose you have tabs open on two different domains and have approved only one of them. The other domain still needs its own consent before the assistant can get at its page content. The plugin's Claude marketplace listing labels Firefox Control "privacy aware" and states this per-domain consent rule in its description.